During a cleanup of Claude Platform on AWS workspaces, a platform engineer at a sporting-goods brand tries to reset each one to its original state. She has heard that some of them keep a record whenever Anthropic staff access their data, and she doesn't know which ones or how to undo it.

That record is Access Transparency. It records Anthropic personnel access to the data that it covers, and once it is on it can't be turned off, so it won't be part of her reset. On Claude Platform on AWS it turns on one workspace at a time, when Enterprise Frontier Safeguards (EFS, in beta) is turned on for the workspace or a customer-managed key is attached to it.

To learn which organizations and workspaces have Access Transparency, she asks the Anthropic account team.